# Troubleshooting: adding prompt caching made Claude API cost per task go up

**Symptom.** You added prompt caching to your Claude API requests, re-ran your eval, and cost per task rose. Caching lowers spend without lowering output quality, so the result looks wrong.

**Check 1: the cache was cold.** Cache writes are billed at 1.25x. When the measured requests are mostly writing to the cache, those writes dominate the total and a real saving reads as a regression. A caching change has to be validated on a warm cache. Run the sample sequentially, leave the first request out, and measure from the second request on.

**Check 2: the diff held more than one change.** If the caching change shipped together with another cost change, you cannot tell which one moved the number, and you cannot revert one cleanly. Split them so that each lever has its own diff. Then re-run the eval that covers the affected traffic class.

**Check 3: the wrong reference point.** Compare against the last configuration you kept. The original baseline is the right comparison only when caching is the first lever applied. Read pass rate alongside cost per task in that comparison.

**Check 4: noise.** One case swinging is no basis for either keeping or reverting. Repeat the trials until the decision is clear of the noise. A small project eval is fine for a single lever like this one as long as trials are repeated, while the final production cutover calls for around fifty cases and at least five trials per configuration.

**Check 5: nothing to measure with.** If the application never records token usage and you have no usage and cost reports, log `response.usage` as a separate diff. It is a free win on its own, and later cost changes can be measured from it.